Two tools at a chain of tutoring centers need access to Claude. The homework-hint widget lives entirely in one Claude Console workspace. The reporting job pulls together work across three of them. The developer wonders whether both should get the widest access for convenience.

Each Developer API key has a **Scope**, chosen in the **Create key** dialog, which is the workspace the key works in. For the hint widget, the fitting **Scope** is its one workspace. For the reporting job, which needs several workspaces, the choice is **Organization**. The wider option carries an obligation: every Claude API request made with that key must name a workspace in the `anthropic-workspace-id` header. Only the reporting job needs multiple workspaces, so only it has reason to take on that header.